**`/list-agents`**

`/list-agents` is the Claude Code command that shows which sessions Claude can reach through cross-session messaging, the feature that carries text between your sessions.

```text
/list-agents
```

The first line of the output, when present, is this session's own name, which your other sessions use to message it. The rows below are the reachable sessions. Running the command is optional, because Claude finds a message's target on its own and needs nothing run beforehand.